A birdwatching journal app sat untouched for a long while. When its author revives it, the feature that turns field notes into trip summaries fails, and the Claude API answers HTTP 404 with `not_found_error`.

Four causes produce this status, and he can rule them out one by one. The model ID may contain a typo, such as `claude-sonnet-4.6` with a dot where the correct ID is `claude-sonnet-4-6`. The ID may belong to a retired model, which is a natural suspect in old code. The model may exist but be unavailable to his organization. Finally, the API endpoint itself may be invalid. A 404 is not retryable, so the request has to change. He compares the ID with the exact IDs in the models documentation, calls `GET /v1/models` to see what his organization can use, and checks the endpoint.